An adverse event can appear in the Investigator's Brochure, device labeling/IFU, Protocol Section 3.3 or FDA-approved labeling and still be unexpected, if it is more severe, more frequent or affects a different body system than those documents list. Unlisted events are unexpected as well, while events matching a listing are expected. When an unexpected event is also related and serious, expedited FDA/IRB reporting is required, and the clinical-trial-protocol skill in Anthropic's life-sciences repository calls it a Suspected Unexpected Serious Adverse Reaction (SUSAR).